**I build frontends with Claude Code in the terminal. I assume I still have to paste browser console errors back to it by hand?**

No. Claude Code works together with the Claude in Chrome extension, available on paid plans, in a build-test-verify workflow. You build with Claude Code in your terminal and deploy to a URL that Claude can reach. Then you test and verify the result in the browser with the extension. When something breaks, Claude debugs from the console logs, reading errors, network requests, and DOM state directly.

The pairing is especially useful for three jobs: design verification, such as comparing Figma mocks to the built output, live debugging, and automated testing.